`fallbacks` is the request parameter for server-side fallback, and it does not work on Claude in Amazon Bedrock when you call the Messages API through the `bedrock-mantle` endpoint. Server-side fallback sits on that endpoint's list of unsupported features. The replacement is the client-side fallback pattern, so code that targets `bedrock-mantle` should use that pattern in place of the parameter.